The response period for a Safety Case under Enterprise Frontier Safeguards (EFS) on Claude Platform lasts 7 days. A customer who holds their own bucket answers the case themselves with a response file. If that customer needs more time, they tell the company serving them, and they do so before the 7 days run out. The serving company should explain this deadline when it sets up the customer's linked workspace.